Connectors let Claude Cowork reach into the tools that teams already use, such as Slack, Google Workspace and M365, so that Claude can read, search and act on real work data. In an enterprise deployment, an admin configures them in the admin console under the organization's connector settings. Priority should go to the connectors that match where users already do their work. People who can connect their everyday tools from day one onboard faster and generate fewer support requests.